**Q: I wanted to spot overdue jobs by looking for a `nextFireAt` in the past when listing cron jobs. None ever shows up. Is that expected?**

It is expected. In the `CronList` output of the Claude TypeScript Agent SDK, no `nextFireAt` value is earlier than the `CronList` call itself. A job whose time passed without a run carries the time of the call instead of its missed time, so a search for values before the call finds nothing.

Otherwise `nextFireAt` is the job's next run time in epoch milliseconds, with jitter (the offset applied to the scheduled time) included. It is an optional number on each entry of the `jobs` array, and it requires TypeScript Agent SDK v0.3.299 or later and Claude Code v2.1.299 or later.